Halfway through a weekend project, Dana, a penetration tester, noticed that most of her code had nothing to do with security. She had written one function to open files for the model, another to search them for `memcpy`, and a third to list files by pattern. The Claude Agent SDK makes that plumbing unnecessary, because it gives an agent Claude Code's built-in file tools. The Claude Cookbook vulnerability detection agent (April 2026, Python, model `claude-opus-4-7`) drives its agentic find loop, the stage that hunts for memory-safety bugs, with the built-in `Read`, `Grep` and `Glob` tools instead of hand-rolled file access. Dana can delete her helper functions and let the agent read the target's C source with those three tools. For any real target, she must have authorization to assess the code.